Before adding background jobs to a travel booking backend, an engineer runs Anthropic's Python async tool loop tutorial program twice and gets two differently worded answers. A smoke test that compares the exact text fails.

The program calls the Claude Messages API with `claude-opus-5-6` and prints Claude's `text` blocks. In a typical run, that model calls the slow tool `run_tests`, waits for the result, and reports the failed test. It waits either by calling the `wait` tool or by ending its turn, and it might first say that the tests are running. The loop handles both ways of waiting.

A pause before the report is normal, because the stand-in `run_tests` sleeps for 10 seconds. The report's wording differs from run to run, so exact-match checks don't suit it. One sample report says that 227 tests passed, 1 failed, and the failing test is `test_login`.